Using Claude as a structured devil's advocate is, according to Anthropic's "The Founder's Playbook: Building an AI-Native Startup," a core use case at every stage of the AI startup life cycle. In the Idea stage it means asking Claude to argue against the idea and to find disconfirming evidence that refutes the hypothesis. The guide says this can surface negative market signals, failed competitors, customer behavior patterns, and structural obstacles. It places the step before customer discovery, the phase of interviewing potential users.